**Can our help center just send billing disputes to Anthropic?** *The Claude charges land on the customer's Anthropic account, after all.*

Those questions belong to you. When you offer Linked billing, the beta Claude Platform OAuth feature that bills Claude API usage in your product to a customer's own Claude organization, you support your customers for everything about your app. That includes the Claude usage you bill to them.

Anthropic gives these customers only two things in their Claude Console: the approval page and the Linked platforms page. Every other question about your app comes to you, so tell customers how to reach your team.